Costs on a usage-based Claude Enterprise plan follow consumption, and the plan itself has no plan-level or seat-level usage cap. An organization that needs predictable costs can have its admins restrict spending for a single user or for the entire organization. The controls for doing this, available at both the user and organization levels, are called spend limits.